**`read_console` (Claude Messages API browser toolset)**

`read_console` is a browser tool in the Claude Messages API, with the input type `BrowserReadConsoleInput`. It returns a tab's console output, meaning log entries, errors and warnings, formatted as one line per entry. The output covers what has accumulated since the driver attached to the tab and since the last read. One warning applies: for a tab that predates the attach, an empty result does not mean there was no traffic.

```
BrowserReadConsoleToolUseBlock
  input: BrowserReadConsoleInput
  name: "read_console"
  toolset_name: "browser"
```